`evaluated_permission: "deny"` with no `evaluation` object beside it is how Claude Managed Agents (beta) records a call to a tool that is not enabled in the session. `evaluation` normally names the permission policy behind an outcome. Here the server denies the call without evaluating a policy at all, so the event has no policy to name. In a session with async tools, the rules for how scripts run determine which calls to a non-enabled tool have an event.